To kick off a Claude Managed Agents session, steer it, interrupt it or confirm an action, the launch-your-agent skill posts to `POST /sessions/:id/events` and follows what happens over an SSE stream. A founder who wants a live view uses the Console, because the skill leaves that view there and does not build it into its own overview page. The primitive behind all of these interactions is called Events in the skill's map.